**Q: Our Claude Desktop config has used `organizationPluginsUrl` for a while, and now I can't find it in the configuration reference. Was it removed? Did our plugins break?**

It was deprecated, which is why it's missing from the reference. Claude Desktop v1.25927.0 (2026-08-04), in its changes for third-party (3P) deployments, deprecated `organizationPluginsUrl` and took it out of the configuration reference. The key was still honored in that release, so the deprecation itself didn't cut off existing setups. The better way to configure organization plugins is `allowedPluginMarketplaces`. Use that key for new configurations and when you revise your existing one.